While reviewing a pull request, Yuki, who contributes to a Model Context Protocol (MCP) SDK, sees that a newcomer has deleted all code that creates session identifiers. The newcomer's comment says that sessions are gone. The SDK still supports older protocol versions.

The deletion goes too far. Under SEP-2567 (created 2026-03-11, status Final), SDKs that support multiple protocol versions keep the code path that generates session IDs, because older versions still use it. What changes is reachability: when the negotiated protocol version is the one SEP-2567 introduces, that path can no longer be reached, and the server runs in stateless mode with no session ID.

Yuki asks for the code to be restored and made conditional on the negotiated version. Servers that still rely on session-scoped state remain on the older version until they have migrated to explicit handles.